Aisha, an identity engineer at a university press, has a finished plan for how staff will be grouped in Claude. Her manager asks what must be completed on her side before any of those groups can be set up.

In Claude Enterprise, three prerequisites block group setup outright:

1. The identity provider (IdP) connection is configured and single sign-on is enforced. Claude reads groups from the IdP.
2. The provisioning app is set up in the IdP, which is what lets groups push to Claude.
3. The domain is verified and claiming is turned on, so people on the domain cannot sign up outside the organization.

Before configuring single sign-on, Aisha should make sure at least two members hold the Owner role as lockout insurance. Claiming comes last, requires enforced single sign-on and live provisioning, and cannot be reversed.